**`session.id` for correlating metrics in Claude Desktop on 3P**

`session.id` is the attribute that links metrics to a session in the OpenTelemetry export of Claude Desktop on third-party (3P). It is needed because the exported metrics don't carry trace context, so trace-based correlation covers only traces and events. Trace export itself, enabled with `otlpTracesEnabled`, relies on Claude Code's session-tracing beta. The structure of the spans may change for as long as the feature stays in beta.